The scientific founder of a two-person startup has a long list of proteins that might be worth aiming a medicine at, and she has to rank them. She asks which data source Anthropic's Bio-Research plugin brings to that job.

Her question falls under the Drug targets category, which the plugin's files write as `~~drug targets`. That placeholder resolves to whichever tool the user connects in the category. The included server is Open Targets, which supports drug target discovery and prioritization. UniProt and STRING are listed as other options in `CONNECTORS.md`, the plugin's connector guide in the `anthropics/knowledge-work-plugins` GitHub repository; neither is an included server.

The distinction matters for setup. The plugin's `.mcp.json` file pre-configures specific MCP servers, its integrations with outside data sources, while any other MCP server in the category also works.